Re-upload now or wait? A film festival's developer faces that choice whenever the check on the screening-notes plugin errors, and his script always re-uploads.

The Plugins API content scan has two similar-looking `errored` reasons with different remedies. For `scan_did_not_finish`, the scan did not finish or its result is no longer available, so he gets a new scan. The API has no request for one. For an organization-owned plugin in a `manual` marketplace, uploading the same files as a new version produces a scan.

For `scan_unavailable`, he checks the unavailable result before doing anything else, starting by reading the version again after a few minutes. When scan results are unavailable, every scanned version in the response shows this value, even one whose scan is `completed`.

If a new scan of the same files ends `errored` with the same `reason`, he stops uploading them and contacts support.